**Block-level `cache_control` in the Claude API**

`"cache_control": {"type": "ephemeral"}`, written as a key inside a content block, is manual cache control for Claude API prompt caching. It is used instead of the top-level `cache_control` parameter, which caches the last cacheable block automatically and is the recommended option. The block-level key is the choice when fine-grained control is needed, because the developer names the specific blocks. A marked text block in Python looks like this:

```python
block = {
    "type": "text",
    "text": "You are an expert on this large document...",
    "cache_control": {"type": "ephemeral"}
}
```